Creating a fresh Console Admin API key resolves one particular 403 among Claude Compliance API errors: the one returned when Safety Cases are requested with a key that predates the organization's access. The replacement must be made while that access is in place. The rule does not explain every refusal nearby, because a 403 on a flagged message may come from different causes and show different messages. Both request types are part of the Safety Cases API.